**Incident review: the recipe assistant's blank answer pane**

*Context.* A cooking site answers questions with `claude-opus-5-6` through the Claude Messages API. It sends recipes as `search_result` blocks, the content type that lets Claude cite an application's own text, with `citations` set to `{"enabled": true}`. The team had just moved those blocks from a tool result into the user message.

*Failure.* The answer pane stopped rendering on a response shaped like this:

```json
[
  {"type": "text", "text": "For a crisp crust, "},
  {"type": "text", "text": "bake at a high heat.",
   "citations": [{
     "type": "search_result_location",
     "cited_text": "Preheat the stone for an hour. Bake the loaf at a high heat, then cool it on a rack.",
     "source": "kb://bread-12", "title": null,
     "search_result_index": 0, "start_block_index": 0, "end_block_index": 1}]}
]
```

*First suspicion, ruled out.* The move was not the cause. Claude attaches `search_result_location` citations automatically for tool-returned and top-level results alike, provided citations are enabled.

*Actual causes.* The renderer read `citations` from every block, yet an answer arrives as several `text` blocks and only those using a search result have that array. It also called a string method on `title`, which may be null. The `source` field is always a string, so it now serves as the fallback label.

```python
def show(blocks):
    for block in blocks:
        if block["type"] == "text":
            print(block["text"], end="")
            for c in block.get("citations") or []:
                print(f" [{c['title'] or c['source']}]", end="")
```

*Side finding.* A highlighter that searched for the answer text inside `cited_text` was removed. The answer may reword a result or use only part of it, whereas `cited_text` reproduces whole blocks because Claude cannot cite a substring of one.